Just one column in a TRES Finance bulk transaction upload CSV is optional, and it is the one absent from the list in the "Missing required column(s)" error. To keep the template aligned, the `tres-upload-tx-header-validation` skill (TRES Finance plugin for Claude Code) still advises writing its name in the header, while allowing blank cells beneath. That column sits in position L and is named `Fiat Value`.